**People keep saying "append-only history" for Claude Mythos 5.2. What does that buy me, and how do I know my code complies?**

Append-only means that you add new turns at the end and leave earlier ones untouched. On Claude Mythos 5.2, a request that fails the prefix check, which catches edits to earlier turns, gets a 400 error. Appending avoids those edits and also keeps the prompt cache warm. If your code builds the `messages` array itself, test it against `claude-mythos-5-2`: run a session with the `thinking-binding-controls-2026-08-01` beta header and `prefix_mismatch_behavior: "drop_block"`, and log `input_transformations`. Fix every `prefix_binding_mismatch` entry that shows up.